**Which error appears when an MCP value can't be converted for Claude**

When an application runs its own Model Context Protocol (MCP) client and passes a value that the Claude API doesn't support to one of the Anthropic SDK's conversion helpers, the conversion fails. What the code should handle depends on the language. Java and C# developers catch `AnthropicInvalidDataException`. Go developers check the returned error for `UnsupportedValueError`, since nothing is thrown in Go. In the other SDK languages that offer these helpers, such as Python and TypeScript, the thrown error is `UnsupportedMCPValueError`.